`td-chop-family` is the skill in Claude's TouchDesigner plugin that deals with the TouchDesigner elements called CHOPs. It builds CHOP chains for four kinds of use: audio, LFOs, animation and data-driven control. The plugin's marketplace listing gives two occasions for using it. One is creating CHOPs, and the other is driving parameters from CHOPs.